`ANTHROPIC_GOOGLE_CLOUD_LOCATION` defaults to `global` on Claude Models on Google Cloud (Anthropic managed) and should be left at that value. Nothing on this platform corresponds to the regional or multi-region endpoints of Vertex AI. Inference is limited to the US through a request field rather than the location: every request includes the setting below. The price multiplier for it is 1.1x, the same as on the Claude API.

```json
{ "inference_geo": "us" }
```